A support bot on Claude Sonnet 5.5 might disable thinking, rewrite an earlier message, or change the conversation's system prompt or tools. Each of those practices can break on Claude Sonnet 5.6. If an app displays reasoning summaries live, it also needs a separate progress indicator, because Claude Sonnet 5.6 returns thinking summaries after it has finished reasoning. Anthropic flagged these points on December 21, 2026, and the resource to work through before the move is the Claude Sonnet 5.6 migration checklist.